Marek tests MCP servers for a hotel booking startup. Each morning he starts the MCP Inspector, ignores what the terminal prints, and types `localhost:6274` into the address bar out of habit. A colleague tells him to stop, and he wants to know why.

The MCP Inspector web client relies on a Node server that can spawn processes on Marek's machine. For that reason the server guards every `/api/*` route with a session token, a secret issued per launch. When Marek runs `npx @modelcontextprotocol/inspector`, the launcher prints a URL with the token in it, in the form of a `?MCP_INSPECTOR_API_TOKEN=...` query string. The right routine is to open that printed URL rather than type `localhost:6274` from memory.